Chen, an identity administrator at a logistics firm, gets a message from a developer: the company's new Claude connector, which signs employees in with their Microsoft work accounts, fails at the token request with the code `AADSTS9010010`. The developer has already rechecked the server's metadata twice.

The missing step is in Entra. When the authorization server for a remote MCP server is Microsoft Entra ID, the MCP server URL must also be registered as an Application ID URI on the Entra app registration. Without it, the token request fails with `AADSTS9010010`. Chen opens the connector's app registration and adds the MCP server URL as an Application ID URI. This comes on top of Claude's usual OAuth discovery requirements, such as a `resource` field in the protected resource metadata that exactly matches the URL users enter in Claude.